# Decision Guide: Which Claude Cowork Feature Fits Your Close-Week Need?

Claude Cowork offers finance teams a plugin, connectors, and scheduled tasks. Each answers a different need during month-end close.

**You want ready-made accounting know-how.** Add the Finance plugin. Its scope runs from journal entries (JEs) and reconciliation to financial statements and variance analysis, and it speeds up audit prep and close. It includes `/journal-entry` plus seven more close-week skills, and matching across ledgers and structuring a JE are things it already knows. If your admin manages plugins and it is not available yet, a reconciliation prompt still works without it.

**You need to explain a variance.** Run the plugin's `/variance-analysis` skill. It decomposes the variance into drivers and supplies narrative explanations and waterfall analysis.

**You want Cowork to work inside your systems.** Set up connectors under Customize → Connectors. Permissions and access remain under your control. For an intercompany reconciliation, choose by what you need:

| Need | Connector |
|---|---|
| General ledger detail and intercompany subledgers from the system of record | NetSuite |
| An Excel recon workbook with working formulas, tie-outs, and a JE upload tab | Microsoft 365 |
| The FX rate sheet and prior-period recon from the shared close folder | Google Drive (optional) |

**You want the recon to run without starting it yourself.** Schedule it. Type `/schedule` in the prompt, or open Scheduled in the Cowork sidebar, and your customized skill is applied to the newest exports automatically. One such task runs every Monday at 9am, checks whether new subledger exports are in `FY26-Close/Intercompany`, runs `/journal-entry` against them, and writes the recon workbook and JE draft to that folder.